**Q: I'm a 1L and have never used this. What actually happens on each card when I drill with `/law-student:flashcards`? Does Claude grade me?**

You grade yourself. The flashcards skill in the law-student plugin (part of Anthropic's claude-for-legal repository) sets out five steps for every card in a drill:

1. Claude shows the question and waits for your answer.
2. You answer, or type "skip" or "don't know".
3. Claude shows the card's answer.
4. You self-assess as `right`, `partial`, `wrong` or `don't know`.
5. Claude updates the card's bucket and its next review date.

A bucket is the card's progress stage: new, learning, review or mastered. Your self-assessment in step 4 determines both changes made in step 5.